A null hash, a null size or the MIME type `application/octet-stream` can appear on a file listed by the Claude Compliance API endpoint List project attachments. These are the values returned when nothing is recorded for the file's preferred downloadable variant. When recorded, the hash is a lowercase hex MD5 and the size is a count of bytes. The per-file `/metadata` endpoint is the place to get authoritative values. On the `ProjectFile` object, the three fields are named `md5`, `size_bytes` and `mime_type`.